Setting `desktopHome`, the key for the Unified Claude beta that combines Chat and Cowork, overrode three other keys in third-party deployments as of Claude Desktop v2.31226.0 (2026-10-08): `chatTabEnabled`, `chatAdvancedFileAnalysisEnabled` and `coworkTabEnabled` had no effect while it was set. The Setup window's Allowed surfaces section gained two switches for it, "Opt into the new Chat and Cowork unified view" and "Chat and Cowork unified view". With the key set, Allow Chat, Allow Cowork and Advanced file analysis were hidden but kept their values, and a single "Chat and Cowork unified retention period" set both retention periods.